**Can I tell my manager that once the Claude Platform user profile is deleted, nothing about that end customer is left?**

That would overstate it. `DELETE /v1/user_profiles/{id}` removes the user profile and the details you supplied for it, including `name`, `external_user_details`, and `metadata`. Two categories survive.

The first is your own: workspaces remain, along with the data stored in them, such as files and message batch results. Anything there that has to be erased needs deleting separately, and before any archiving, because an archived workspace's files and batch results can no longer be downloaded or deleted.

The second is Anthropic's: it keeps its trust and safety records about that user profile ID, and the delete doesn't remove them.